A developer comparing prompt versions for a Claude-powered product-description generator finds one version listed as free. Their table script could not work out that version's cost and fell back to zero, and a colleague nearly chose it as the cheapest option.

For hillclimbs, the round-by-round tuning loop in Claude Platform's eval workflow, a custom results page (one beyond the standard `report.html`) includes cost columns in each variant's row. A cost that could not be computed is written as "not measured", never as `$0`. A zero reads as a real figure, while the words tell the reader plainly that the figure is missing. The fix for the description generator's script is to drop the zero default and print "not measured" in that cell whenever the cost cannot be computed from the run's files.